During a traffic spike, a coding-help bot for an online course starts handing refusals to learners, although it is set up to pass declined Claude API requests to a backup model. On quiet days the same setup works well.

One possible cause is that the fallback model, the one meant to take over a refused request, couldn't run. The refusal then comes back with `stop_reason` set to `refusal`. When the fallback model was rate limited or overloaded, the response carries a clue: `stop_details.recommended_model` names a model.

The developer checks that field on each refusal that arrives despite fallback, then retries on another model in the bot's own code if the refusal category allows it. Rate limiting and overload are not the only cases in which no fallback runs, so a refusal with no model named there calls for checking other causes.